**We budgeted 244 tokens for the bash tool, then upgraded from Claude Opus 4.6 to Claude Opus 4.7. Is that number still right?**

No, it goes up. The bash tool definition adds 244 input tokens on Claude 4.6 and earlier models, but 325 on Claude 4.7 and later models and on Claude Mythos Preview.

That amount sits on top of the tool use system prompt, which the Claude API includes whenever any tool is present. With `tool_choice` set to `auto`, Claude Opus 4.6 totals 244 + 497 = 741 tokens, while Claude Opus 4.7 totals 325 + 675 = 1,000. Leave room for what the commands produce as well: command outputs (stdout and stderr), error messages and large file contents all consume further tokens.